**Which version and beta headers go with Get Slack Workspace?**

*"I've called other Claude API endpoints for ages and figured I'd paste my usual headers for the Claude Tag workspace lookup. Anything special?"*

Check the values first, because this one is in beta. Get Slack Workspace (`GET /v1/organizations/claude_tag/slack_workspaces/{id}`) accepts two headers that are both marked optional: `anthropic-version`, a string, and `anthropic-beta`, an array of beta names. The documented example request sets them like this:

```
anthropic-version: 2026-10-21
anthropic-beta: experimental-claude-tag-2026-10-21
```

Matching those two values keeps your request in line with that example, which also authenticates with `Authorization: Bearer $ANTHROPIC_API_KEY`.